**Reading a compromise step for your deployment tool**

To run a step of the Claude Enterprise MCP tunnel compromise response correctly, match it to how the stack was deployed; these rules hold unless the step says otherwise. On Docker Compose, work from the install's deployment directory. On Argo CD or `kubectl apply` (Kustomize counts), use the Helm instructions when none exist for your tool. If the install carries another install name, put it wherever the default appears. Helm's defaults are the file `values.yaml` and the name `mcp-tunnel`.